The owner of a US landscaping design firm wants a simple way to check the first charge of the year for her ten employees' Claude access. Everyone has the same seat type, the company pays month by month, and the cycle starts on New Year's Day.

On a monthly Claude Team plan, the charge is the number of seats at the beginning of the billing cycle multiplied by the seat price. Anthropic's worked example matches her case: a plan with 10 Standard seats on January 1, the first day of the billing cycle, is charged $250, calculated as $25 × 10 seats and due on January 1. Her actual total may differ, because the example excludes taxes and uses monthly prices that are subject to change. Current pricing for her location is shown at claude.ai/upgrade.